The 2026 State of AI Agents Report lists four agentic tasks that respondents rated most impactful after data analysis and process automation. Managing and summarizing internal knowledge bases drew 41%, complex customer query resolution 35%, competitor and market monitoring 30%, and personalized content creation 25%. That last task varied by company size: 32% of startups and small and medium-sized businesses (SMBs) named it, against 23% of enterprises.